Mei began a database migration with Claude in the desktop app, then walked to her other monitor and picked up the same conversation in a terminal. She assumed both windows shared one live view and planned to type in whichever was closer.

They do not: a conversation open in two places at once leaves each unable to see the other's work. Claude Code 2.1.354 (December 21, 2026) added a notice for this situation. It appears when a conversation is resumed in a terminal while it is still open in the desktop app or in another terminal.

When Mei sees the notice, she knows that what Claude does in the terminal is invisible to the desktop app's copy, and the reverse. She chooses one place to continue the migration and stops sending prompts from the other.